# Comparing the Python and TypeScript verifier agents

The Agent SDK Development Plugin, in Anthropic's `claude-plugins-official` repository, pairs its one command, `/new-sdk-app`, with two verifier agents. A verifier agent examines a Claude Agent SDK application for correct setup and best practices. Python projects go to `agent-sdk-verifier-py`, and TypeScript projects go to `agent-sdk-verifier-ts`.

| Check | `agent-sdk-verifier-py` | `agent-sdk-verifier-ts` |
|---|---|---|
| SDK installation and version | Yes | Yes |
| Language setup | Python environment (`requirements.txt`, `pyproject.toml`) | TypeScript configuration (`tsconfig.json`) |
| SDK usage and patterns | Yes | Yes |
| Type safety and imports | Not listed | Yes |
| Agent initialization and configuration | Yes | Yes |
| Environment and security (`.env`, API keys) | Yes | Yes |
| Error handling and functionality | Yes | Yes |
| Documentation completeness | Yes | Yes |

Two differences show in the table. Each agent inspects its own language's setup files, and only the TypeScript agent lists type safety and imports as a check.

The step before verification also depends on the language. Once `/new-sdk-app` has scaffolded a project, it performs syntax validation if the project is Python and type checking if it is TypeScript. It then launches the verifier that matches the language, without being asked.

Both agents report in the same format. The report gives an overall status of PASS, PASS WITH WARNINGS or FAIL. It also sets out critical issues that prevent functionality, warnings about suboptimal patterns, the checks that passed, and specific recommendations that reference the SDK documentation.